DeBank's `all_token_list` endpoint, as described by the `tres-asset-balance-validation` skill in the TRES Finance plugin for Claude Code, returns a wallet's native tokens, such as ETH and BNB, as separate per-chain entries. Each entry carries a `chain` field, and the endpoint does not aggregate the balances across chains. The skill relies on this when it compares a multi-chain wallet's TRES balances with DeBank.